**Q: I'm fairly new to this. A coworker mentioned "Black Duck MCP" and said that it puts Black Duck's security analysis right inside Claude Desktop. Did I understand that correctly?**

Yes, that matches how it is described. The Claude marketplace listing for the Black Duck Security Scanner plugin says that "Black Duck MCP brings Signal's AI-powered security analysis directly into Claude Desktop." Black Duck MCP is the name that the listing uses for what the plugin offers, and Signal refers to Black Duck Signal, which supplies the AI-powered vulnerability scanning. Claude Desktop is where you work with it, but the processing involves Black Duck's side too: the source content that you scan is sent to Black Duck's remote analysis endpoint.